**If we adopt Enterprise Managed Auth, I assume our MCP server has to learn to handle a whole new kind of token from Claude. Right?**

No, the new token goes to your authorization server. With Enterprise Managed Auth for Claude connectors (Team and Enterprise plans), Claude presents your authorization server with a signed JSON Web Token (JWT) called an identity assertion. The authorization server validates that assertion and returns an access token.

Your MCP server then receives the same kind of bearer token that it would receive after the interactive OAuth flow. The assertion is what Claude trades in at the authorization server, and the access token is what arrives with tool calls. Accepting and validating identity assertions is therefore the authorization server's job.